**Sessions started by a project's own sessions**

*If a session in one of our projects starts another session for a user, does that one come back when I filter the Compliance API by project? I was planning to use `chats_count` to catch anything missing.*

Generally it doesn't come back. On `GET /v1/compliance/apps/sessions/remote`, the `project_ids[]` filter, which covers Claude Enterprise projects in the new projects experience, leaves out sessions that one of the project's sessions starts on a user's behalf. Threads running on a user's machine are the exception to that exclusion.

Your planned check won't reveal the gap. The project's `chats_count` field doesn't include those started sessions either, so they are absent from both the filtered list and the count.